Scripted test chats for a wedding-seating planner on Claude Fable 5.2 come back with assistant turns that hold no reasoning, so the developer cannot tell whether her per-turn reminder, injected and later stripped, does damage.

Preserved thinking on the Claude API verifies replayed `thinking` blocks against the conversation that produced them, so a capture made to test a harness must contain those blocks. There are two ways to get them. She can drive the conversations with tasks that need reasoning, such as seating 120 guests under conflicting constraints, or capture with `output_config.effort` raised. On Claude Fable 5.2 that means this request field:

```json
"output_config": {"effort": "max"}
```

Everything else stays as production sends it, including the system prompt, the tools and the message handling, so that the replay measures the harness that really ships.